The history swap in Python keep-tail compaction (Claude API, beta `compact-2026-09-04`) rebuilds the conversation from two pieces: `summary`, the response to the compaction request, and `recent`, the messages kept verbatim.

```python
if summary.stop_reason == "compaction":
    history = [{"role": "assistant", "content": summary.content}, *recent]
```

The summary's content is wrapped in an `assistant` message and placed in front, with the kept messages unpacked after it. Any stop reason other than `"compaction"` skips the assignment, so `history` stays as it was.